**Q: My understanding is that the Adspirer plugin for Claude is only a reporting layer that pulls ad numbers together. Is that all it does?**

No, reporting is one part of it. According to its Claude marketplace listing, Adspirer is a performance marketing and paid media agent that plans, launches, manages and optimizes campaigns, and the listing says it does so "across every major ad platform." It also reports on all of those platforms in one place, which is the part you had in mind. So the claimed scope runs from planning a campaign through launching and adjusting it to measuring results. The listing adds that new campaigns start paused and the user approves the moves.